A homework-research tool for a school library blocks a few essay-mill sites on its lead agent. The developer wonders whether a helper, configured separately with looser settings, becomes a back door to those sites.

It does not. In a Claude Managed Agents (beta) multiagent session, the lead is the coordinator and its helpers are roster agents. A roster agent's `web_search` and `web_fetch` calls answer to three sets of lists at the same time:

1. its own `allowed_domains` and `blocked_domains`
2. the lists of every agent that called it
3. the coordinator's current lists

Allow-lists intersect, so a domain has to survive each of them. Block-lists are unioned, so a block in any layer applies. The essay-mill sites blocked on the coordinator therefore stay blocked for the helper, and delegating can never widen web access. One caution follows: allow-lists with no overlap make every call fail with `url_not_allowed`.